Once an Amazon Bedrock region was in use in version 2.15.0 of the Anthropic CLI (`ant`), released 2026-12-01, `ant messages create` was directed to Bedrock too. That same region, set by `ANTHROPIC_BEDROCK_REGION` or `--bedrock-region`, was mandatory for the beta commands named `ant beta:bedrock:*`. For a person who needed the requests to reach a different URL, the release offered the variable `ANTHROPIC_BEDROCK_BASE_URL` and the matching flag `--bedrock-base-url`.